CMEK and Access Transparency are connected: attaching a CMEK key can turn Access Transparency on. CMEK refers to customer-managed encryption keys, which Anthropic uses to encrypt certain data at rest that Claude stores while the customer keeps control of the key. The scope of this side effect varies, since Access Transparency may be turned on for the whole organization or for a single workspace.